Several laws apply to one AI system that an in-house lawyer is reviewing, and she does not want them blended into a paragraph that hides which rule says what.

Section 6, Regulatory classification, of the default template in the aia-generation skill (ai-governance-legal plugin, repository anthropics/claude-for-legal) keeps them apart. It has one subsection for each applicable regime in the regulatory footprint, the list of regimes kept in the plugin's practice profile. Each subsection gives:

- the tier under that regime, with a pinpoint citation to the controlling provision;
- prohibited practices triggered, either none identified or the specific provision and why;
- applicable obligations with citations, such as transparency, documentation, human oversight, testing and registration;
- effective or enforcement dates;
- any ambiguity or open interpretation.

These citations are generated by an AI model, so she must verify them against a legal research tool before relying on the assessment.